**I'd like to filter my traces down to just Claude's tool calls. What are those spans called?**

Tool spans use one of three OpenTelemetry names: `anthropic.tool_use <tool>`, `anthropic.mcp_tool_use <tool>` or `anthropic.custom_tool_use <tool>`. Each is a fixed prefix, then a space, then the tool's name, as in `anthropic.tool_use bash`. The type of tool decides the prefix: server tools and Managed Agents agent toolset tools get the first, MCP tools the second, and application-defined tools run by a tool runner the third. Tool spans come from the Anthropic SDK and the Claude API, though only the SDK emits the custom tool span. All three have the span kind `INTERNAL`.